**Logging out and back in after the Claude Enterprise seat migration**

Logging out and logging back in is the step every employee should take once the Claude Enterprise seat migration is complete, meaning after Standard and Premium seats have been converted to Claude Enterprise seats. It applies to the Primary Owner, to Owners and to Users alike. Doing so refreshes the experience and ensures that legacy settings are not cached.